A managed identity, whether system-assigned or user-assigned, gives an Azure resource the identity it uses for Claude API federation. In Microsoft Entra ID it exists only as a service principal, with no app registration. After attaching it, note its **Object (principal) ID**. Entra puts this GUID in both the `sub` and `oid` claims of issued tokens, and the Anthropic federation rule matches on it. It is shown on the resource's **Identity** page, or for a user-assigned identity on the managed identity resource's **Overview** page.